# Reading and configuring plugin marketplaces in the Claude API

In the Claude API, a plugin marketplace is the place where Plugins live. An organization can have marketplaces of its own, and its members can have personal ones. Three endpoints under `/v1/organizations/plugin_marketplaces` list these marketplaces, retrieve one, and change a setting on one.

```
GET  /v1/organizations/plugin_marketplaces
GET  /v1/organizations/plugin_marketplaces/{marketplace_id}
POST /v1/organizations/plugin_marketplaces/{marketplace_id}
```

The first call, List Plugin Marketplaces, covers both kinds of marketplace, the organization's own and its members' personal ones. The results are ordered newest first.

The second call, Get Plugin Marketplace, narrows the view to a single marketplace. The caller puts the marketplace's ID in the `{marketplace_id}` part of the path, and the endpoint retrieves that marketplace.

The third call, Update Plugin Marketplace, uses the same path as the second but is sent with `POST`. It sets the default installation setting of a marketplace. Its scope is narrower than that of the list call, because it is for one of the organization's own marketplaces, while the list also includes personal ones.

A default set this way passes down to the Plugins inside the marketplace. Each Plugin that has no setting of its own takes the default as its organization-wide setting. The rule also reaches forward in time: a Plugin added to the marketplace after the update gets the same default, provided that it too has no setting of its own.